**We call Claude through a couple of clouds. Is the `stop_reason: "refusal"` response a beta thing, and which models and platforms have it?**

Refusal responses are stable on every supported platform: the Claude API, Amazon Bedrock (bedrock-runtime included), Claude Platform on AWS, Claude Models on Google Cloud in both the Anthropic managed and Google managed forms, and Microsoft Foundry.

These models are supported:

- Fable: `claude-fable-5-2`, `claude-fable-5-1`, `claude-fable-5`
- Mythos: `claude-mythos-5-2`, `claude-mythos-5-1`, `claude-mythos-5`
- Opus: `claude-opus-5-6`, `claude-opus-5-5`, `claude-opus-5`
- Sonnet: `claude-sonnet-5-6`, `claude-sonnet-5-5`
- Haiku: `claude-haiku-5-5`

A refusal is an HTTP 200 response with that stop reason. A few of its `stop_details` fields do depend on a beta: `fallback_credit_token` and `fallback_has_prefill_claim` come with one of the fallback credit betas.